**When Claude Desktop's Organization settings and a device policy disagree, which one wins?**

*I've managed fleets for years and assumed the stricter rule takes precedence. We turned off "Auto-updates" in Organization settings, yet our MDM-managed laptops seem to ignore it.*

The stricter rule doesn't automatically win. For the Claude Desktop controls that Enterprise plan owners set in Organization settings (beta, Claude Desktop 4.29.0 or later), a policy on a computer that sets the matching key overrides the organization control on that computer, even when the policy is looser. "Auto-updates" has an extra trigger: the `autoUpdaterEnforcementHours` key counts as a match too. Check whether your MDM profile sets `autoUpdaterEnforcementHours` or `disableAutoUpdates`, since that would explain why those laptops follow the policy.